**Q: My accounting software already knows my country, currency and year end. I'm assuming Anthropic's Small Business plugin looks there before asking me. Is that right?**

Yes, that is what the plugin's currency and locale rule instructs. When a ledger connector (the link to your accounting system) is live, skills are told to read country, currency and financial year end from the organisation record before putting a question to the owner. The lookups it names are:

- QuickBooks: `company_info`
- Xero: `get_organisation_info` and `get_organisation_financial_year`
- MYOB: `myob_get_financial_year_dates`
- NetSuite: `ns_getSubsidiaries`
- Zoho Books: `get_organization`

Field names differ from one connector to another, so a skill should pull whatever the connector exposes and ask you only for what it does not.